Content that needs to be rearranged at 850px is poorly served by a tablet breakpoint fixed at 768px, and moving that breakpoint usually means a project-wide configuration change touching every responsive utility in the codebase. Anthropic's October 10, 2025 article "Build responsive web layouts" uses this mismatch to describe the cost of framework utilities. The benefit it sets against that cost is faster development through consistent breakpoint conventions and pre-tested patterns, which frameworks like Bootstrap and Tailwind provide.